**Annotated request: what each line of a Claude API beta call does**

Below is the head of a raw HTTP request to the Claude API that switches on a beta, meaning a feature or model capability that has not yet joined the standard API.

```http
POST /v1/messages
Authorization: Bearer YOUR_API_KEY
anthropic-version: 2026-10-21
anthropic-beta: BETA_FEATURE_NAME
content-type: application/json
```

*Line 1* targets `/v1/messages` with `POST`. *Line 2* presents the API key as a bearer token. *Line 3* sets `anthropic-version` to `2026-10-21`, and *line 5* declares a JSON body.

*Line 4* is the opt-in. Replace `BETA_FEATURE_NAME` with the exact name that the feature's own documentation gives. SDK users get the same effect from the `betas` parameter. Opting in means accepting experimental terms: the feature can change in breaking ways (with notice), can be deprecated or removed, can carry its own pricing or rate limits, and may be unavailable in some regions.

Line 4 can hold more than one name. The Claude API reads `anthropic-beta: feature1,feature2,feature3` and three separate `anthropic-beta` headers as the same request. The CLI offers the same pair of choices, `--beta feature1,feature2` or `--beta feature1 --beta feature2`. Repeating the header fails on Claude Models on Google Cloud (Google managed), where only one `anthropic-beta` header is read.

That line also travels beyond the Claude API. Claude Platform on AWS, Claude in Microsoft Foundry, both variants of Claude Models on Google Cloud (Anthropic managed and Google managed), and Claude in Amazon Bedrock on `bedrock-mantle` endpoints all take beta names in `anthropic-beta`. The spelling of a name never changes between the platforms that accept it, although a given platform may not accept a given beta.